Priya administers the Claude apps gateway, the service that signs developers in and forwards their requests to Amazon Bedrock. A developer reports that a request keeps getting blocked, and Priya can't tell which of the guardrail's filters is responsible.

The gateway can log this. In `gateway.yaml`, she sets `guardrail_trace: true` on the Bedrock upstream. The key defaults to false and sits beside the `guardrail` block, not inside it.

```yaml
upstreams:
  - provider: bedrock
    region: us-east-1
    auth: {}
    guardrail:
      id: gr-abc123
      version: "1"
    guardrail_trace: true
```

She restarts the gateway, has the developer send the request again, and finds that request's `guardrail.trace` event in the gateway's audit log. The gateway server must run Claude Code v2.1.314 or later.